A bike-share operator's agent resolves a lost-item report in three or four steps. The team expected a dramatic discount from reused context and sees a modest one.

Short sessions gain less from prompt caching, which Claude Managed Agents applies itself. On Anthropic's scripted tasks with Claude Haiku 5.5 (October 7, 2026), sessions had a median of 4 requests. Most input tokens arrived as tool results on the second or third request and were read from the cache only once or twice. The caching factor, meaning uncached token cost divided by cached token cost, was 1.7 with each session priced alone.

Test setup can raise the figure. On the counts as recorded it was 1.9, because the five side-by-side attempts of each task read each other's cache entries. For unrelated rider sessions, the operator should price each session by itself.